UDP receive buffer size warnings can appear in the logs of cloudflared, the component that connects an MCP tunnel stack outward to the tunnel edge. For MCP tunnels on Claude Platform, a research preview feature, these warnings are a QUIC tuning hint and not an error. If the tunnel won't connect, the common causes lie elsewhere: a missing, expired, or miscopied `TUNNEL_TOKEN`, or a firewall blocking outbound TCP/UDP on port 7844.